`send` on the SDK message thread helper returns a reply that reads like any ordinary message from the Claude Messages API. Message threads (beta) change how much of the conversation is uploaded, and the response stays the usual message with a list of content blocks. In Python (`anthropic` 2.2.0 or later), loop over `reply.content` and pick the text blocks. In TypeScript, each `thread.send(...)` is awaited, while creating the helper is not.

```python
thread = client.beta.messages.thread(model="claude-opus-5-6", max_tokens=16000)
reply = thread.send({"role": "user", "content": "Name three prime numbers."})
for block in reply.content:
    if block.type == "text":
        print(block.text)
```